**An empty-state graphic that has to go**

The results pane of a server-log analysis tool is blank until a user asks the built-in agent a question. To fill the space, an engineer pasted in Claude Code's ASCII art and styled the surrounding pane to resemble Claude Code, assuming this was fine because the label above it uses an approved name.

An approved label does not settle the matter. The tool integrates Claude Managed Agents (beta), and the branding rules for partners restrict visuals along with names. The not-allowed list includes Claude Code-branded ASCII art and visual elements that mimic Claude Code.

The engineer should remove the pasted art, drop the imitative styling, and fill the pane with a graphic in the log tool's own design, since a partner's product should keep its own branding. If a replacement design seems borderline, the Anthropic sales team (https://www.anthropic.com/contact-sales) answers branding compliance questions.